The product manager of a language-tutoring app wants replies to feel like a live conversation. At present the tutor, which runs on Claude through Vertex AI, shows three dots and then drops a finished answer on the screen all at once. His team has considered a livelier waiting animation, but that would only decorate the delay of a standard response, which can last 10-30 seconds. Response streaming addresses the delay directly. Learners see text appear chunk by chunk as Claude generates it, which makes the chat feel much more responsive. The Python SDK offers two ways in: passing `stream=True` to `client.messages.create`, which yields events to iterate over, or calling `client.messages.stream`, whose `text_stream` yields only the text. The server then forwards each chunk to the app as it arrives.